A game studio's build-review agent was set up with an older team configuration listing a code reviewer and an advisor. The developer plans to modernize it over several small updates.

Claude Managed Agents (beta) calls for a single step: to leave the `coordinator` type, send the whole `multiagent` block in one `agents.update()`. The old `agents` entries keep their forms and move to `subagents.predefined_agents`. The advisor, which the agent consults mid-turn, becomes its own member, `advisor: {"type": "enabled", "model": ...}`. The Python dictionary below shows the block, with variables holding the reviewer agent and the advisor's model:

```python
multiagent = {
    "type": "multiagent_20261001",
    "subagents": {"type": "enabled", "predefined_agents": [reviewer.id],
                  "inline_agents": {"type": "disabled"}},
    "advisor": {"type": "enabled", "model": advisor_model},
    "workflows": {"type": "enabled", "predefined_agents": [reviewer.id],
                  "inline_agents": {"type": "disabled"}},
}
```

Because workflows (background runs of many agents) are enabled here, the same update carries a `system` prompt line saying when to start a run. Amazon Bedrock doesn't accept this type.